**A short Java program that sends async requests and then exits**

A command-line tool might fire several asynchronous Claude API requests and then close its client as it wraps up. With the Anthropic Java SDK, closing must come last: let each `CompletableFuture` returned by calls such as `client.async().messages().create(params)` finish before the client is closed. If the client closes while calls are still pending, one of them can fail, and the exception in that case is `RejectedExecutionException`.